**Our managed settings give Claude Code a one-hour prompt cache, and I want to test how five minutes compares. Is there an override?**

Set the `FORCE_PROMPT_CACHING_5M` environment variable to `1`:

```bash
export FORCE_PROMPT_CACHING_5M=1
```

It forces the five-minute time to live (TTL) for both of Claude Code's request buckets: the main conversation, and everything else, such as subagents and compaction. Claude Code checks it first, so it beats each bucket's environment variable and setting, a subagent's `cacheTtl` frontmatter value, `ENABLE_PROMPT_CACHING_1H=1`, and the defaults.

Your case matches two of its intended uses: comparing the two TTLs and overriding a longer TTL set in managed settings. The third is debugging cache behavior.